**Q: Sprouts Data Intelligence is just one search tool, isn't it?**

No. The Claude marketplace listing for Sprouts Data Intelligence, which opens Sprouts.ai's B2B prospect database to natural language queries, names seven tools. One of them, `sprouts_data_intelligence`, shares its name with the listing itself. The full set is:

- `sprouts_data_intelligence`
- `move_to_sprouts`
- `query_templates`
- `query_refinement`
- `search_history`
- `icp_analysis`
- `sprouts_user_preferences`

Two names begin with `query_`, and three contain the word `sprouts`. The remaining two are `search_history` and `icp_analysis`.